All outbound traffic at a steel mill leaves through a gateway that the network team controls. A developer who wants Claude to query the furnace-schedule server keeps getting `HTTP 403 Forbidden` and is about to request another credential.

A new token doesn't help with this error in the tunnel client's log of a Claude Enterprise MCP tunnel. The cause is a restriction, so check each one that the organization uses:

- **IP allowlist:** if the egress address (the address that traffic leaves from) is missing, ask an Owner to add it.
- **WebSocket upgrades:** the forward proxy, meaning the mill's gateway, has to allow them.
- **Tenant Restrictions:** any such list on the forward proxy must include the tunnel's organization.

The first fix needs an Owner, and the other two are made on the forward proxy.